First-party treatment is the working rule for Claude Platform on AWS: Anthropic operates it, its API surface matches the first-party Claude API with same-day parity apart from per-feature exceptions, and Amazon Bedrock's feature-availability restrictions do not apply. Managed Agents has only three differences there. A session runs autonomously for at most 6 hours before it needs reauthentication. Sessions on self-hosted environments cannot attach memory stores. Self-hosted workers authenticate with IAM/SigV4 or an AWS-Console API key plus the `AnthropicSelfHostedEnvironmentAccess` managed policy.